The QuickDesign CLI has commands for inspecting its live model registry. `quickdesign video models` lists the active video models, and `quickdesign image models` lists the active image-edit models. `quickdesign cost` shows every model grouped by category, and `--category video` narrows that view. Given a model's slug (its identifier), a duration and a resolution, the same command returns the exact compute for that combination.

```bash
quickdesign video models
quickdesign image models
quickdesign cost
quickdesign cost --category video
quickdesign cost <slug> -d <duration> -r <resolution>
```